Two occasions trigger `workflow_run.status_running` in Claude Managed Agents (beta), on a session whose agent has dynamic workflows turned on. One is the start of the workflow run, which can come a while after `workflow_run.created`. The other is a resume following a pause at the budget. A resume after an interrupt might not send it. The event also has no guaranteed first place among status events, because a run that is idle from the start might get `workflow_run.status_idle` before it.